**Q: An engineer left last month and was removed from our Claude Enterprise organization. Are the plugins he built gone, or can I still look through them?**

They are still there. Removing a member doesn't remove that member's plugins. They stay in the Plugins API inventory under the member's `user_id`, and the `owner_user_id` filter still finds them. You can read their details, download the files for review, and delete the ones you don't want with `DELETE /v1/organizations/plugins/{plugin_id}`. Deletion works for a member-owned plugin only when its marketplace source is `manual`.

Don't wait for account deletion to clean up for you. These plugins can stay in the inventory even after the member's account is deleted.